Every Tuesday, Aisha's security team gathers around a shared spreadsheet, reads through the new findings and assigns owners. The routine works for now, but she wonders how much growth it can absorb before items start slipping.

Anthropic's post "Preparing your security program for AI-accelerated offense" advises planning for an order-of-magnitude increase in finding volume. Intake, triage and remediation tracking all need to keep pace with the growing number of vulnerabilities being exposed. The post describes her arrangement almost exactly, warning that a team still working from a spreadsheet and a weekly meeting is unlikely to keep up.

To cope with the sheer volume, Anthropic says it is worth considering some amount of automation, with humans in the loop. Aisha can look at which parts of intake, triage and tracking could be automated while her team stays involved.